Six weeks before the bar exam, Noor decides that she wants to concentrate on the most frequently tested material and give up full coverage. She uses the `/law-student:study-plan` skill from the law-student plugin in Anthropic's claude-for-legal repository. That skill normally uses cram mode when the exam is less than 4 weeks out, so her calendar alone would put her in normal mode with learning, drilling and review phases.

The `--cram` flag is the user override for this. It forces cram mode even if the exam is more than 4 weeks away:

```
/law-student:study-plan --cram
```

Cram mode means 80/20 high-yield prioritization, daily MBE volume, and a taper over the last 2-3 days. The skill is direct about the tradeoff: the plan prioritizes high-yield topics over full coverage, and the student will leave gaps.